Every hour, a scheduler at a pet-insurance company reapplies the same plugin access rules, and its developer expects twenty-four history entries a day. Most days show none, and she suspects that logging is broken.

Nothing is broken. Writes made through the Plugins API, which is available to Claude Enterprise organizations only, are recorded on the organization's Compliance API Activity Feed. However, a write that changes no field or setting records nothing. Sending an installation setting identical to the current one therefore leaves no event.

When the scheduler does change something, the event is attributed to the API key that made the call. The key appears as an `api_actor` carrying its `apikey_` ID. To see what the scheduler actually altered, she can pick out the feed events whose actor holds that key's ID.